# Decision guide: skills/ or commands/ for a Claude Code slash command

**Does the choice change how the command works?** It does not, according to the example-command skill in Anthropic's `anthropics/claude-plugins-official` repository. That skill says a slash command written as `skills/<name>/SKILL.md` is functionally identical to the legacy `commands/example-command.md` format. Loading works the same for both, and the arrangement of files is the only difference.

**Which layout suits a new plugin?** The README of the repository's example-plugin recommends the `skills/` directory format for new plugins. It keeps `commands/example-command.md` as a reference for the legacy layout.

**Where is a model of the preferred layout?** Open `plugins/example-plugin/skills/example-command/SKILL.md`. It is a sample user-invoked skill, one that a person triggers with a slash command, and it demonstrates both the layout and the options for frontmatter, the YAML settings at the top of the file.

**How does the sample tell users which arguments to give?** Its `argument-hint` field carries hints that the user sees. Angle brackets surround the required argument, and square brackets surround the optional one:

```yaml
argument-hint: <required-arg> [optional-arg]
```

**What does the sample ask Claude to do?** On invocation, Claude is told first to parse the arguments the user provided, next to perform the requested action using allowed tools, and finally to report the results back to the user.